**Q: We already have a Claude Platform organization that our own staff use. Can customer traffic for Enterprise Frontier Safeguards go through it? And do we need one organization per type of offering?**

No to both. When offering Enterprise Frontier Safeguards (EFS), serve all of your end customers, meaning your own customers, from an external organization. Keep it separate from the organization that you use internally. You don't need to split further by classification, because promptable and non-promptable offerings can share that external organization. Two cases use a different container instead: on Claude Models on Google Cloud (Google managed), serve end customers from a separate project, and on Amazon Bedrock, serve them from a separate account. Both kinds of offering can share that project or account as well.